# Four Claude Legal Artifacts Compared

Legal artifacts are the ready-made, editable templates in Anthropic's Claude for legal teams offering. Four of them are compared below by what the user supplies, what Claude produces, and how results are marked or traced.

| Artifact | User supplies | Claude produces | Marking and tracing |
|---|---|---|---|
| Tabular review | A set of attached agreements | One row per agreement, with questions worth asking across the top | Risky answers are flagged, and every answer links to the exact passage it came from |
| Regulatory tracking | A description of what the company does and where it operates | A timeline of upcoming laws and regulations, grouped by topic | Each item is scored for impact on the business, and every development links to its official source |
| One front door for Legal questions | Approved guidance and a record of who covers what | Immediate answers to routine questions, with everything else routed to the right lawyer | Status is on time, at risk, late, or waiting on the requester |
| Jurisdiction comparison | A question and the countries or states that matter | A single table answering the question for each place | Answers are marked yes, no or conditional, and every cell links to the law it relies on |

Two of the four lay out their answers as tables, but they vary different things. Tabular review asks several questions of many agreements, and adding a new column puts another question to every agreement. Jurisdiction comparison holds one question fixed and changes the country or state.

The front door artifact differs from the others in who uses it. Colleagues ask their questions in plain words, and the artifact either answers from the approved guidance or passes the request to a lawyer.